**Worked example: starting an estate brief in Claude for Financial Advisors**

Suppose an advisor using Anthropic's Claude for Financial Advisors plugin types "estate meeting brief" and names no one. That phrase is one of the triggers of the plugin's estate-and-tax-brief skill. Others are "estate brief", "estate and tax brief", "estate plan review for [client]", "check [client]'s trust funding", "are [client]'s beneficiaries up to date" and "does [client]'s estate plan match their accounts".

The skill has one required input, the household name, so its instructions have Claude ask for that before doing anything else. Say the advisor answers with a surname that matches two households. Under the skill's disambiguation rule, Claude is to show both candidates and ask which is meant. Nothing is pulled until the household is confirmed, and the skill forbids proceeding on a name match alone.

With the household settled, the skill directs Claude to send out the data reads of Steps 1 through 4 as subagents of the type `claude-for-financial-advisors:source-extract`. Each read is its own `Agent(claude-for-financial-advisors:source-extract)` call, all placed in a single message and each run in the foreground with `run_in_background: false`, so that every result returns within the same turn. If tools were found for Schwab and Addepar but for no other account platform, the message would hold five calls: the CRM, the estate plan, the tax look-back, Schwab and Addepar. The estate-plan and tax reads both go to Wealth.com.

The finished brief begins with the CRM material. It reports what was discussed and actioned since the last meeting, drawn from Wealthbox, Redtail or Salesforce, so that the upcoming meeting doesn't retread old ground.